`extra_field()` adds a request parameter for which the Anthropic Rust SDK (in beta) has no type. It is called on the request params with the parameter's name and value, and it returns the params to send. This is one of the SDK's forward-compatibility tools, which let you use Claude API features that its types don't cover. The name `new_parameter` below is a placeholder.

```rust
let params = params.extra_field("new_parameter", true);
let message = client.messages().create(params).await?;
```